"Ecosystem adoption — what we use and what we ban" is Section 1 of the Claude Code Migration Kit's RULEBOOK.md template. It has the team decide once which of the target ecosystem's idiomatic alternatives are adopted and which are banned. Its table covers the async model, standard library I/O, string/bytes policy, third-party dependencies and the error model. For third-party dependencies, the suggested default is none unless a rule names the crate or package. The template warns that without these decisions every agent decides differently and the codebase becomes "a museum of styles."